A person who wants updates posted to one particular Slack channel without being asked first can give Anthropic's proactive work agent a standing rule that allows it. Higher-risk actions are treated differently: payments and deletions are examples of steps for which the agent is still designed to seek approval beforehand. Both the standing rules and the approval requests are part of Claude Duet.